Security posture activities, of type `org_security_control_attestation_updated`, are part of the ordinary Compliance API Activity Feed. A team whose security information and event management (SIEM) integration pulls the entire feed from `GET /v1/compliance/activities` is therefore already receiving them. The exception is an integration that sends an `activity_types[]` filter leaving this type out. The filter value that selects these activities looks like this in a cURL request:

```bash
--data-urlencode "activity_types[]=org_security_control_attestation_updated"
```

Receiving them still leaves two checks: unrecognized values and late activities.